`next_page` is the field that tells you whether a list of Claude Platform user profiles has ended. The list is finished when `next_page` is `null`. The number of profiles on a page is not a reliable signal, since a response might hold no user profiles, or fewer than `limit`, before the list ends. Code that collects restricted or banned profiles should keep requesting pages until it sees the `null` value.